Finding a record in an app's data, whether in the development database or the live one, is a task a user can hand to Claude. Removing workflows and fields that have fallen out of use is another. Bubble, the visual app builder, lists both in its Claude marketplace entry as requests users can make once Claude is working through the Bubble MCP (beta).